Sometimes the evals used to test a skill need improving. The grader agent in skill-creator, a plugin in Anthropic's anthropics/claude-plugins-official repository, can say so: it lists `suggestions`, pairing each `assertion` with a `reason`, and adds an `overall` comment. This critique appears only when the grader identifies issues worth raising, so a `grading.json` file may lack it. The optional field that carries it is `eval_feedback`.